**No alert for dropped or skipped organization events**

Anthropic sends no notice when it drops an organization webhook event, when it disables your endpoint, or when it skips an event because the endpoint is disabled. To find such gaps in this Claude API beta feature, verify first that `state` still reads `enabled`, and next inspect the user profiles, encryption keys, or storage buckets that your events concern. This catch-up check belongs on a schedule (daily, for example). Repeat it after outages, after re-enabling the endpoint, and when event types are first added to it.